**Q: My background compaction request on the Claude API came back without a summary. Is my history damaged, and can I retry?**

Nothing is lost. Background (async) compaction, a beta Messages API feature enabled by `compact-2026-09-04`, builds a summary while the conversation continues. It uses the same `stop_reason` check as the regular compaction loop, which waits for the summary: you swap only when the value is `"compaction"`. A response with no compaction block leaves the history untouched. In the Python SDK:

```python
def swap_in(history, summary, sent):
    if summary.stop_reason == "compaction":
        history[:sent] = [{"role": "assistant", "content": summary.content}]
```

Here `sent` is the number of messages the compaction request held. Once the failed response has arrived, no compaction request is pending, so your program is free to start a new one.